**I'd like to see which organization and workspace a Claude API response is tied to. Can the SDK show me the HTTP headers, or do I have to drop down to plain HTTP?**

You can stay in the SDK. The headers you want are `anthropic-organization-id` and `anthropic-workspace-id`, and the Anthropic SDKs let you read response headers through a raw-response accessor. Its name varies by language:

| SDK language | Raw-response accessor |
| --- | --- |
| Python | `with_raw_response` |
| TypeScript | `.withResponse()` |
| Java | `.withRawResponse()` |
| C# | `WithRawResponse` |
| Go | `option.WithResponseInto()` |
| PHP | `->raw` |
| Rust | `.with_response()` |

Ruby is the exception. In the Ruby SDK you read response headers with middleware, the same middleware that gives you the request ID of a successful call.